**Catching a permission rule that Claude Code would skip**

A permission rule such as `rm -rf`, entered without a tool name, is one that Claude Code would skip the next time it starts. From version 2.1.332, a rule of that kind is rejected and the user is shown why. The check lives in the `/permissions` command and covers rules in general that would be skipped at the next start, with the missing tool name as one example.